**Structured outputs streaming: chunk size and pauses**

Structured outputs, the Claude API capability that covers JSON outputs (`output_config.format`) and strict tool use (`strict: true`), stream in pieces, and the size of those pieces might change. Client code therefore shouldn't depend on a particular chunk size. A stream can also pause for a long time, and during such a pause the API sends `ping` events. Two pings can be 30 seconds apart, which means a client's idle timeout has to be set higher than 30 seconds.